**Q: My host gives the model a generic tool for reading MCP resources, and the model just used it to open a `SKILL.md`. Should I count the skill as loaded now?**

Do not count it. SEP-2640 (Skills Extension for MCP, created 2026-04-23) says hosts MUST NOT treat a `resources/read` of a `SKILL.md` as a load when it arrives outside the skill-loading path, the host's own route that verifies content and applies any required approval. A generic resource-reading tool, a resource browser and a user inspecting the server all fall outside it.

Such a read grants no approval, opens no window of acting on the skill, and confers no standing on the skill's supporting files. If you return the content to the model, you SHOULD handle it like any other resource read. To have the read load the skill, route it through the skill-loading path instead.